One audit log export from a Claude Enterprise organization covers the last 180 days and collects every audit log in that window. The person who starts it must be an Owner or Primary Owner of the organization. The standard path is to open Organization settings, choose Data and Privacy, and click "Export logs". That route is closed when the organization uses customer-managed encryption keys, since the button can't export data in that setup.